# Design note: driving self-hosted Claude Managed Agents from an agent's shell

A coding agent can set up the Docker Compose development stack of self-hosted Claude Managed Agents for a person. Its shell may differ from a person's terminal: variables may vanish between commands, and no interactive terminal may be available. These rules account for both cases.

**`ant` commands need variables added.** The `ant` CLI finds your server through `ANTHROPIC_BASE_URL` and `ANTHROPIC_API_KEY`, the latter holding the server API key. If the shell drops variables, set both in each command. Otherwise the request goes to the hosted service.

```bash
export ANTHROPIC_BASE_URL=http://127.0.0.1:8400 \
  ANTHROPIC_API_KEY=$(grep '^CMA_SERVER__API_KEY=' .env | cut -d= -f2); \
  ant beta:agents list --format raw
```

**`docker compose` commands need variables removed.** Values in the shell can reach the server through Compose, so each Compose command gets an `env -u` prefix for three names:

```bash
env -u ANTHROPIC_BASE_URL -u ANTHROPIC_API_KEY -u ANTHROPIC_AUTH_TOKEN \
  docker compose up --build -d
```

**Chatting may need two commands.** `ant beta:sessions connect` works only in an interactive terminal. Lacking one, post the message with `ant beta:sessions:events send` and fetch the answer with `ant beta:sessions:events list`.

**The console is opt-in.** Try the console on the server only when the person asks. That step uses `COMPOSE_FILE=docker-compose.yml:docker-compose.oidc.yml`. In a shell without persistent variables, put that assignment in front of every `docker compose` command from the console step onward.

**The Claude API key stays with the person.** They edit the secrets file `.env` themselves. The agent doesn't ask for the key or print the file.